**Decision guide: contacting Anthropic to buy Claude**

A person arriving at the Contact sales page on claude.com can work through a short set of questions to find the right option.

*Is the need custom support for the Claude API, or a large and complex deployment?* If so, the sales team is the intended contact. Anthropic describes this team as able to provide resources for exactly those two cases: custom support with the Claude API, and large, complex deployments.

*Is the goal simply to begin using Claude right away?* Then the self-serve plans are the stated alternative. The page presents them as the path for anyone who wants to get started now rather than go through sales.

*Is speed the main concern, but some guidance is still wanted?* The page includes a chat with a buying agent, offered as a way to skip the wait. According to Anthropic's wording, chatting with the buying agent lets a customer get started in minutes. The entry point is a "Chat now" button.

*Is the question technical rather than commercial?* The same page also links to a support center, where visitors can browse articles, see product details and get answers to technical questions. That link is separate from the sales contact and the buying agent.